A subscriber on a Claude Pro, Max, Ultra, or Team plan who expects to go past the plan's included limits can pay less for that extra use by buying credits ahead of time. Paying in advance lowers the price by as much as 30% against the standard rate for usage credits, and the biggest savings go to the biggest purchases. Anthropic sells these prepaid, discounted credits as usage bundles.